Thirty seconds is the time a busy executive should need to grasp a company's entire story from its profile slide. Meeting that standard means packing each quadrant to capacity, and maximum information density is ranked as the #1 goal. The standard is written into fsi-strip-profile, a skill for building pitch book company profiles that Anthropic publishes in the investment-banking plugin of anthropics/financial-services on GitHub.